**Which team owns file staging?**

*We have an app team that starts Claude Managed Agents sessions and an infra team that runs the self-hosted sandboxes. Each thinks input files are the other's job. Who does what?*

Both teams own a part of it in Claude Managed Agents (beta).

The app team's code creates the session and writes file references, such as an S3 path or commit SHA, into its `metadata` field (`Metadata` in C# and Go).

The infra team's spawn script or `--on-work` handler, which launches the sandbox for claimed work, retrieves the session with `GET /v1/sessions/{session_id}`, reads those references, and stages the files into the working directory before any tool runs. It has to retrieve the session because the claimed work item holds the session ID but no metadata.

Anthropic covers neither part, as it doesn't mount files or GitHub repositories into self-hosted sandboxes.